**Five mistaken beliefs about Claude Platform workspaces and keys, corrected**

Workspaces group API keys, members and limits within a Claude Platform organization. These assumptions about them are wrong.

**"Removing a person from a workspace disables every key they touched."** The outcome depends on the key type. Their personal key stops working in that workspace shortly after the removal. A workspace key, the legacy kind without an owner, goes on working.

**"A service account key belongs to whoever created it."** It survives the removal of its creator. What ends it in a workspace is removing the service account from that workspace, and the key stops shortly after that.

**"An admin has to create a workspace for Claude Code."** Anthropic creates the Claude Code workspace automatically the first time a member signs in to Claude Code with their Claude Console account. Its purpose is to hold Claude Code's API keys, usage and rate limits apart from the organization's other workloads.

**"Claude Code keys outlast their owner, like workspace keys."** Each key in the Claude Code workspace is bound to the member who created it and stops working once that member is removed. Claude Code mints these per-user keys at sign-in, and they cannot be created manually from the Console.

**"Every workspace we have ever made counts toward a hard ceiling."** The cap is 1,000 workspaces per organization by default, and neither archived workspaces nor the default workspace count. Organizations that need more can contact their account team.